The clinical-trial-protocol skill in the anthropics/healthcare GitHub repository lists seven things as required before proceeding with a clinical study based on a protocol it generates:

- biostatistician review and sample size validation
- an FDA Pre-Submission meeting
- IRB review and approval
- clinical expert and regulatory consultant engagement
- legal review of the protocol and informed consent
- site investigator review and input
- sponsor completion of all [TBD] items in the protocol